**Dictated words left unsent in Claude Code**

If a recording in Claude Code's tap mode (voice dictation toggled by single taps) ends by itself, nothing that was transcribed goes to Claude yet. The words wait in the prompt input, and pressing `Enter` submits them. To learn the cause, such as reaching the 10-minute limit or losing the microphone, read the footer and look for the text that starts with `dictation stopped`.